Olu runs IT for a small clinic network and is connecting a new server to Zoom. Among the incoming requests is one that isn't about any meeting: it carries a token and seems to expect a particular answer.

This is Zoom's URL validation challenge, and the webhooks runbook in the Zoom plugin from Anthropic's knowledge-work-plugins repository covers it as its third check. The request arrives with `event = endpoint.url_validation`. The handler should take `payload.plainToken`, hash it with the webhook secret, and return two values: the expected `plainToken` and the computed `encryptedToken`. The runbook says both values must be returned exactly.

In practice, Olu's code needs a branch that recognizes the `endpoint.url_validation` event and answers it with that pair, when required, instead of passing it to the logic that handles ordinary events.